**Q: We haven't decided whether to offer Claude for Microsoft 365 yet. Am I locked into whatever I pick in the Products step during Claude for Government setup?**

Your choice isn't permanent. The **Products** step of the Claude for Government organization setup wizard is marked **Optional** in the step list, and you can change its switches later from the Config page in the organization admin portal. Those switches determine which Claude applications your members can sign in to. When you do turn a product on, members can sign in to it unless your tenant administrator has turned that product off for the whole tenant.